**I have a feature to build where later steps depend on earlier ones. Parallel subtasks have to be independent, so how does the orchestration mode example handle ordering?**

It splits the job across several calls. The `Workflow` tool description in Anthropic's Python orchestration mode example for the Claude API offers multiphase sequencing: understand, design, implement and review each become their own workflow call, and the results of one phase are read before the next begins. Subtasks within a call stay independent, while the dependencies fall between phases.

The description also calls a hybrid approach a useful default. The main agent scouts inline first, meaning it investigates directly to discover the work-list, and then fans out over the items it found.